The testing workpaper template in the sox-testing skill of Anthropic's Finance & Accounting plugin opens with the control's ID, description, owner (filled in by the tester), type, frequency, key status, relevant assertions and testing period. Next come the test objective, which is to determine whether the control operated effectively throughout the period, then test procedures and expected evidence. Results are marked Pass/Fail per sample. An exceptions table records description, root cause, compensating control and impact. The template ends with a conclusion and "Tested by" and "Reviewed by" sign-offs.